Itinerary ideas become part of a traveler's actual schedule once they appear as calendar events. Claude can make those entries itself, writing them straight into the calendar. A user who planned a trip with Claude and keeps a Google Calendar could say, "Add all activities from my itinerary to my Google Calendar with location details and event notes."